# Glossary: the data an EFS bucket can hold

The terms below belong to Enterprise Frontier Safeguards (EFS). EFS is in beta, and access to it falls under your agreement with Anthropic, such as the Internal use only terms, the Commercial Terms of Service, and the Service Specific Terms.

**Customer-owned storage.** A bucket in your own cloud account that receives a workspace's data. Three categories of data can go into it, and each has an entry here.

**Sealed Safety Data.** Prompts, responses, and model reasoning, encrypted in Anthropic's format. It exists for automated safety monitoring, and your team can't read it even though it sits in storage you own. EFS requires customer-owned storage for this category.

**Transcript.** A readable copy of a prompt and its response. Its audience is your own team.

**Safety Correspondence.** The umbrella name for three items: Safety Cases, Safety Notices, and the Safety Case Responses that you write. Prompts and responses are never part of it. Reviewing the Safety Cases is your team's job.

## Telling the categories apart

Two questions separate the three categories.

1. Does the data include prompts and responses? If it doesn't, it is Safety Correspondence.
2. If it does, can a person on your team read it? A readable copy is a Transcript, and the encrypted form is Sealed Safety Data.

Model reasoning appears only in the definition of Sealed Safety Data. A Transcript is defined as the prompt and the response, so the two categories differ in content as well as in readability.